**Do I need a separate path rule for every file tool?**

*I assumed Claude Code needs one permission rule for Grep, another for Glob, another for Write, all repeating the same folder. My settings file is going to get long.*

It can stay short, because the file tools share two path-pattern rule formats:

```
Read(~/secrets/**)
Edit(/src/**)
```

A `Read(...)` rule applies to four tools: Read, Grep, Glob and LSP. An `Edit(...)` rule applies to three: Edit, Write and NotebookEdit. So a single `Read(~/secrets/**)` entry covers searching that path with Grep or Glob as well as opening files there, and a single `Edit(/src/**)` entry covers targeted edits, file creation or overwriting with Write, and NotebookEdit under that path.